**Why the prices arrived as text**

An e-commerce engineer parses query results from Amazon Redshift and finds that her `numeric` price column comes back in quotes, while the order counts are plain numbers.

The Amazon Redshift Data API wraps every cell in `Records[]` as a single-key object, and the key tells the JSON type:

```json
[{"longValue": 42}, {"stringValue": "foo"}, {"isNull": true}]
```

The redshift-api skill reference in Anthropic's claude-tag-plugins repository lists the mapping:

- `stringValue` holds varchar, char, text, date, timestamp, numeric and super.
- `longValue` holds int2, int4 and int8.
- `doubleValue` holds float4 and float8.
- `booleanValue` holds bool.
- `blobValue`, a base64 string, holds varbyte.
- `isNull` is `true` for any NULL.

Her prices are `numeric`, so they belong under `stringValue` and her code converts them itself. The parser should read each cell's key, because a NULL in any column arrives as `isNull`.